**Preparing an entry with or without a connected ERP**

A journal entry can be prepared in Anthropic's finance plugin even without a connected system. In that case Claude is instructed to suggest connecting an ERP or data warehouse, pasting trial balance data or uploading a spreadsheet, and to ask the user for general ledger balances, supporting schedules and, optionally, earlier entries. With an ERP or data warehouse connected, Claude pulls the trial balance for the period, the relevant subledger detail and same-type entries from the prior period, and identifies the affected accounts' current ledger balances. These instructions form step one of the plugin's `journal-entry` skill.